A `403` from the Claude Tag API (beta, Claude Enterprise only) is read by first looking for an error code. With a code, it is an access error, and the cause is the kind of key, the key's scopes, or a change that your organization can't make. Without a code, one possible cause is that the request came from a Claude sandbox with restricted network access. In that case, send it from outside the sandbox.